# Design briefing: browser microphone transcription with Zoom Scribe

**Context.** The `scribe` skill in the partner-built Zoom plugin for Claude is a reference for Zoom AI Services Scribe. It spans synchronous single-file transcription, asynchronous batch jobs, webhook-driven batch status updates, and Build-platform JWT generation and credential handling, and its triggers include "zoom scribe", "fast mode transcription" and "transcribe audio file". It also covers a browser microphone pattern called pseudo-streaming, in which repeated short file uploads stand in for a stream.

**Mechanism.** The pattern builds on fast mode, Scribe's synchronous single-file call, placed behind an async wrapper that accepts a request and is then polled. The loop has four steps:

1. Record microphone audio in short chunks.
2. Send each chunk through the async fast-mode wrapper.
3. Poll until the chunk is complete.
4. Add each chunk's transcript to the running text, in sequence.

**Starting settings.** The skill suggests this cadence:

| Setting | Value |
|---|---|
| Chunk size | 5 seconds |
| Acceptable chunk range | 5–10 seconds |
| Chunk requests in flight | 2–3 |

**Costs.** Four drawbacks are named in the skill. Uploading again and again adds overhead. Chunk boundaries introduce drift. Browsers vary in the codecs and containers they use. Stitching the partial transcripts together adds complexity.

**Standing.** The skill describes pseudo-streaming as a practical UI pattern for incremental transcript updates. It also says to treat it as a fallback demo pattern and not the preferred production architecture, and it states that the pattern does not replace `rtms`, the plugin's skill for real-time live media.